An audiobook producer's project page has three buttons: edit the assistant, archive, delete. Testing them during a bulk chapter-proofing job, the developer finds that edit always fails, while the other two fail on some tries and cut the job short on others.

The job is an open dynamic workflow run in Claude Managed Agents (beta), and the requests follow different rules:

- Changing the session's `agent` with `sessions.update()` returns 400 with `workflow_run_open` while any run is open, paused or not.
- An archive or delete might be refused with a 400, whose `error.details.error_code` can be `"workflow_run_open"`, whatever status the session reports. It might instead be accepted, which ends the run.

Because a refusal isn't guaranteed, the server can't serve as the safety check. The page should disable archive and delete for as long as the producer wants the run's work.